**Validation endpoint behavior for `type: wag`**

The validation endpoint for OAuth credentials in Claude Managed Agents has no way to test a `wag` credential, the vault credential behind workload authorization grants (beta, self-hosted). Sent one, it returns a `400` error. To check a grant, start a session with only the vault that holds the credential, ask for an MCP tool, and look for an `agent.mcp_tool_result` event with the tool's answer, then continue with the remaining session tests.